Dmitri works in Claude Code all day on software for a bicycle rental shop. He wants it to know how to build an interactive interface for a Model Context Protocol (MCP) server, and he would rather not clone repositories or copy folders around.

Claude Code can install the MCP Apps skill directly. MCP Apps are interactive UI applications built from MCP tools and resources, and a skill is a folder of instructions and resources that the agent loads when relevant. Dmitri enters two commands in Claude Code, in this order:

```
/plugin marketplace add modelcontextprotocol/ext-apps
/plugin install mcp-apps@modelcontextprotocol-ext-apps
```

The first adds `modelcontextprotocol/ext-apps` as a marketplace, and the second installs `mcp-apps` from it. To confirm, he asks "What skills do you have access to?" and looks for `create-mcp-app` among the available skills.